The "Picking the Right Model" workshop at Code with Claude is split into two phases. Phase 1 is the audit, a take-home that attendees are meant to run on their own eval suites after the conference. Phase 2 is the sweep, which runs an eval across models and inference settings and is the exercise built live in the session. The workshop README explains why the audit matters: "A sweep is only as trustworthy as the eval underneath it."